An auction watcher running on `claude-opus-5-5` follows several lots at once. Two bugs surfaced in its browser code. After a sold lot's tab closed, no remaining tab was marked as the current one. Separately, a request to read a background lot returned text from whichever page happened to be in front.

Each bug breaks a rule of the browser toolset in the Claude Python and TypeScript SDKs (beta). First, the state report that a driver returns from `_browser_state` (`browserState` in TypeScript) must mark exactly one tab as active whenever any tab is open: never zero, never two. The driver should therefore report another tab as active once the active one closes. Second, every member (browser action) that accepts a `tab_id` must operate on the tab that ID names, so the read has to look up its target from `tab_id` instead of defaulting to the front tab.